A technology reporter is comparing how makers of AI coding tools explain what happens to customers' code. For Augment Code, Anthropic's case study lists three parts. Augment implemented a system that requires users to verify their access before viewing any codebase. It holds what the case study calls SOC 2 Level 2 certification. And it relies on Google Cloud's infrastructure, where it uses Claude. Together, the case study says, these help Augment protect customer data. Guy Gur-Ari, Augment's Chief Scientist, gave the reporter a quotable summary in the same piece: “Everything stays inside Google Cloud.” He added, “This makes our security story very clean and simple to explain to users.” Security was one of three main reasons Augment chose Claude on Google Cloud.